Groups in Claude Enterprise link members to custom roles. This is role-based access control, abbreviated `rbac` in Admin API paths and scope names. A group is not owned by one organization; it belongs to the parent organization and every organization under it. Reach depends on the key. One issued for a single organization can hold `read:rbac_groups` and `write:rbac_groups` and reaches the groups available to that organization, while one that works across all organizations reaches every group.